Once a grant-writing assistant has settled a proposal's structure, the remaining turns are small wording fixes. Its developer wants to stop paying for the stronger model at that point and has been starting a fresh conversation to do so.

A restart is unnecessary with the advisor tool on Claude's Messages API (beta), which lets an executor model consult an advisor model. A follow-up request can leave the `advisor_20260301` tool out of `tools` while `advisor_tool_result` blocks remain in the history. The API keeps those blocks, and the executor cannot call the advisor in that request.

Two things must hold. No advisor call may still be pending, and the request must still carry the `advisor-tool-2026-03-01` beta header, which the API needs to accept the old result blocks. The header does not cover thinking blocks. If the history contains those, removing the tool invalidates them and the request can get a 400 error.